**Q: I'm reading up on agents for the first time. What specific abilities does the Claude Agent SDK cookbook README credit Claude Code with, apart from understanding code?**

Five abilities are listed in the Claude Agent SDK cookbook README, which says that what makes Claude Code special isn't just code understanding. By its account, Claude Code can:

- break down complex tasks into manageable steps autonomously;
- use tools effectively and make intelligent decisions about which tools to use and when;
- maintain context and memory across long-running tasks;
- recover gracefully from errors and adapt its approach when needed;
- know when to ask for clarification versus when to proceed with reasonable assumptions.

The README presents these in support of its view that Claude is exceptionally good at agentic work.